**Does wrapping it with a user message get past a pending tool call?**

*Lone `system.message` bounced while my session was in `requires_action`. Thinking I'll just add a `user.message` to the same request. Good workaround?*

Usually not. When a Claude Managed Agents (beta) session is idle with stop reason `requires_action`, the API rejects a `system.message` sent alone and also one sent with a `user.message`, and it keeps doing so until you resolve the pending tool events. The narrow exception is a session with async tools, which can accept a `user.message` with the `system.message` placed after it. That exception doesn't cover a standalone system message. For any other session, either resolve the pending tool events first or have the `system.message` trail a tool result event in the same request.